**Q: I'm a regular user at a company on Claude Enterprise. I've clicked through every settings page and can't find whether my seat is Standard or Premium. Where is it hiding?**

You haven't missed it. On legacy seat-based Claude Enterprise plans, the ones with Standard and Premium seats, members below the Admin role can't view their own seat type anywhere in Claude. Seat types appear in the **Tier** column of **Organization settings > Members**, and only Admins and above can see it.

To find out which seat you hold, ask an Owner or an Admin in your organization to look it up for you. The answer affects your usage limits, because Premium seats have higher limits than Standard seats.